Four phases lead from an unexplored data warehouse to a finished, company-specific analysis skill. Claude first connects to the database and discovers its schema (Database Connection & Discovery), next interviews the analyst (Core Questions), then writes the files (Generate the Skill), and finally hands them over (Package and Deliver). This sequence is Bootstrap Mode of data-context-extractor, a skill in the Data Analyst plugin of Anthropic's anthropics/knowledge-work-plugins repository.